**How much throughput a small Claude Code team needs**

An allowance of 200k-300k tokens and 5-7 requests per minute for each person suits a team of 1-5 developers who run Claude Code through a Claude Console (API) organization. With 5-20 developers, plan on 100k-150k tokens and 2.5-3.5 requests per minute each. A group of 20-50 needs about 50k-75k tokens and 1.25-1.75 requests per minute per person. These are the recommended per-user TPM (tokens per minute) and RPM (requests per minute) values for Claude Code. They help size a rate limit that the whole organization shares.